**Q: Code review flagged my `json.loads` call on a Claude JSON output as unguarded. What should the guard look like in the Python SDK?**

Gate the parse on `stop_reason`. Only `end_turn` should reach `json.loads`. Treat every other value, including `schema_enforcement_failed` on models later than Claude 5.5, as no usable output.

```python
import json
import anthropic

client = anthropic.Anthropic()

response = client.messages.create(
    model="claude-opus-5-6",
    max_tokens=1024,
    messages=[{"role": "user", "content": "Extract the city: The meetup is in Lisbon."}],
    output_config={
        "format": {
            "type": "json_schema",
            "schema": {
                "type": "object",
                "properties": {"city": {"type": "string"}},
                "required": ["city"],
                "additionalProperties": False,
            },
        }
    },
)

if response.stop_reason == "end_turn":
    texts = [block.text for block in response.content if block.type == "text"]
    print(json.loads(texts[-1])["city"])
else:
    print(f"No usable output: {response.stop_reason}")
```

The schema travels in `output_config` under `format` with type `json_schema`. Inside the guard, the code gathers the `text` blocks and parses the last one.